Telling a workspace's own rate limit apart from one it inherits matters when a Claude Rate Limits API (Admin API) workspace list is requested with `include_inherited=true`, since both kinds come back together. Check the limit's `source` object. An inherited limit, whose `value` matches the organization's `org_limit`, carries `{"type": "organization"}`. A stored override carries `{"type": "workspace"}`, like this one, which holds the workspace to 1000 requests per minute against an organization limit of 4000:

```json
{
  "type": "requests_per_minute",
  "value": 1000,
  "org_limit": 4000,
  "source": { "type": "workspace" }
}
```